Three questions about an updated agent proxy rule are answered by its `ccr_agent_proxy_rule_updated` activity in the Claude Compliance API feed (`GET /v1/compliance/activities`). What the rule does with a session's matching outbound request ("allow", "deny", "require_approval" or "unspecified") is in `action`. Whether it is enforced, only observed or switched off ("enforce", "shadow", "disabled" or "unspecified") is in `mode`. The kind of connection it applies to ("http", "mysql", "postgres", "ssh", "tcp" or "unspecified") is in `protocol`.